**Many threads reporting on one stream**

When a workflow run (one execution of a program an agent wrote) fans out to many agents in Claude Managed Agents (beta), their threads' status events land on the same session event stream as the run's own events. Telling them apart takes two steps. First, record which threads were announced by a `session.thread_created` event holding the run's `workflow_run_id`. Then match each status event by the thread it names in `session_thread_id`, which is `SessionThreadID` in C# and Go, `sessionThreadId` in Java, and `sessionThreadID` in PHP.